# Design note: one Claude Code process per transcript

Agent view in Claude Code lists background sessions, which run without an interactive terminal of their own, as rows that you can open. Opening a stopped session's row normally resumes its saved conversation. When another live Claude Code process on the same machine already has that conversation open, resuming would put two writers on one transcript, so Claude Code declines to start the second process.

The refusal comes in two wordings, chosen by what holds the conversation:

```text
Can't open — this session is running in another terminal
This conversation is already open in another running Claude session — use that one, or close it and try again
```

## Holder is not a background session

The first wording covers processes such as a `claude -p` run or a terminal in which you resumed the conversation. The row carries the label `Open in a terminal` as well. You can carry on where the conversation is running. To open it from agent view, exit the holding process or wait for it to finish, and then try the row again.

## Holder is another background session

The second wording means that a different background session has the conversation. Work in that session, or stop it and retry.

## History

Before v2.1.248, the second wording was the only refusal. Claude Code didn't treat a conversation resumed in a terminal as open, and opening its row started another process that wrote to the same conversation.